The latest `tool_result` block before a `compaction` block decides whether an async tool call counts as running under threshold compaction (beta) on the Claude API. One async call can have several result blocks, and the call is running if the last of them has `status: "running"`. On a message thread, search your own copy of every message you sent, including the request that reached the trigger. Do this after you confirm the block's `content` and before you create the new thread.